`zoom-meeting-sdk` and `zoom-video-sdk` are two separate skills in the partner-built Zoom plugin for Claude, and the plugin's Query Routing Playbook gives each its own signal. The first, `zoom-meeting-sdk`, covers meeting runtime integration and receives queries about embedding full Zoom meetings or webinars. The second, `zoom-video-sdk`, is described as a custom media UX runtime and receives queries about building a custom video session experience. The playbook is a reference file of `zoom-general`, the plugin's routing skill.